LaTeX is the default notation that Claude's latest models use for mathematical expressions, equations and technical explanations. To switch to plain text, add this instruction to the prompt:

```text
Format your response in plain text only. Do not use LaTeX, MathJax, or any markup
notation such as \( \), $, or \frac{}{}. Write all math expressions using standard text
characters (e.g., "/" for division, "*" for multiplication, and "^" for exponents).
```

It both names the markup to exclude and supplies the ordinary characters to write with.